# Reference card: the numbers behind the memory tool's `view` command

Claude's memory tool is client-side, so your application answers each `view` call, which shows a directory or a file under `/memories`. The recommended behavior involves a handful of numbers.

| Number | Where it applies |
|---|---|
| 2 | Levels of depth in a directory listing |
| 6 | Width in characters of a line number, right-aligned and padded with spaces |
| 1 | Number of a file's first line |
| -1 | End value in `view_range` meaning "through the end of the file" |
| 16,000 | Characters beyond which a file's text view is truncated, per Claude's tool description |
| 999,999 | Most lines a file may have before `view` returns an error |

**Directories.** Begin with `Here're the files and directories up to 2 levels deep in {path}, excluding hidden items and node_modules:`. Each following line holds a human-readable size such as `5.5K` or `1.2M`, a tab, and a path. Names starting with `.` are omitted, and so is `node_modules`.

**Files.** Begin with `Here's the content of {path} with line numbers:`, then give each line as its padded number, a tab, and the content.

**Ranges.** `view_range` is optional and applies to text files. `[1, 10]` selects lines 1 through 10, and `[40, -1]` selects line 40 onward. Because long files are described as truncated, expect ranged follow-up calls.

**Oversized files.** Past the line limit, return `File {path} exceeds maximum line limit of 999,999 lines.`

**Images.** The tool description also tells Claude that `view` displays `.jpg`, `.jpeg`, and `.png` files, so image paths can appear in calls.